Copying a working request from one language into another is how a cooking school's contractor builds Claude features across its four codebases. The line that caps the length of the reply keeps tripping him up, because he can't remember whether it takes an underscore.

That line is the max-tokens setting of a Messages API request, which the Claude API quickstarts set to 1000. Each Anthropic SDK spells it in its own way:

- Java uses a builder method in camel case: `.maxTokens(1000)`
- PHP uses a named argument in camel case: `maxTokens: 1000`
- Ruby uses a keyword with an underscore: `max_tokens: 1000`
- Rust uses a builder method with an underscore: `.max_tokens(1000)`

Java and Rust both chain it onto a `MessageCreateParams` builder. PHP and Ruby pass it directly in the `create` call. Moving a Ruby request to PHP therefore means changing `max_tokens:` to `maxTokens:`.